# Briefing: Regulatory and Patent Coverage in the Amass Connector

**Subject.** The Amass Connector is a Claude marketplace connector that, by its listing's account, lets Claude search and reason over 60M+ cross-linked life science records. Regulatory approvals and patents are two of the record types, alongside peer-reviewed publications, conferences, clinical trials, drugs and genes.

**Relevant workflows.** Among the uses that the listing says Amass can power are:

- regulatory intelligence (FDA and EMA)
- drug approval and label comparison
- patent landscape and freedom-to-operate research
- due diligence and competitive intelligence
- AI agents that require grounded biomedical evidence

**Regulatory data.** Amass calls its data collections "Cores," and the regulatory one is RegulatoryCore. The listing puts it at 7K+ approvals from the FDA and the EMA. Behind those approvals are 466K+ parsed document sections, taken from labels, SmPCs, EPARs, review documents and regulatory history. Labels thus appear both in the Core's contents and in the label-comparison workflow.

**Patent data.** PatentCore is listed at 16M+ life science patents. It supports full-text search and includes CPC/IPC classifications, patent families, assignees, inventors and chemical compounds.

**Status caveat.** PatentCore is in Preview, a label that the listing does not attach to RegulatoryCore. Anyone planning patent landscape or freedom-to-operate research with the connector should keep that status in mind.

**Attribution.** The record counts and workflow descriptions above are claims made in the Amass Connector's marketplace listing.